Kenji runs the back office of a bicycle repair shop and wants customer emails turned into tidy records for his job board. He has been asking Claude to "reply in JSON" and cleaning up the text by hand. He assumed tools were only for running functions.

Tools in the Claude API serve two purposes. They support workflows that run client-side tools and functions, and more generally they fit whenever you want the model to produce a particular JSON structure of output. Kenji can define a client tool whose `input_schema`, a JSON schema, describes his record:

```json
{
  "name": "record_repair",
  "description": "Record a repair request from a customer email.",
  "input_schema": {
    "type": "object",
    "properties": {
      "bike_model": { "type": "string" },
      "problem": { "type": "string" }
    },
    "required": ["problem"]
  }
}
```

He puts this in the `tools` parameter. When the response contains a `tool_use` block, its `input` field holds the record.